**The Chief of Staff Agent's Context File**

Anthropic's claude-cookbooks GitHub repository contains a set of recipes for building agents with the Claude Agent SDK. One of the example agents is a Chief of Staff, and its project context lives in `claude_agent_sdk/chief_of_staff_agent/CLAUDE.md`, a document titled "CLAUDE.md - Chief of Staff Context". The company that the document describes, TechStart Inc, is a sample, and its figures, people and decisions are all sample data.

Headed sections organize the document. It opens with a company overview, a financial snapshot, the team structure and key metrics. It then covers current priorities, compensation benchmarks, board composition and the competitive landscape. Recent decisions, upcoming decisions and risk factors follow, and a section on available scripts comes last. Together these headings give the agent the business background for its role, and every business section draws on the made-up TechStart Inc.

A reminder addressed to the agent closes the file: "As Chief of Staff, you have access to financial data in the financial_data/ directory and can delegate specialized analysis to your subagents (financial-analyst and recruiter)." A subagent here is a second agent to which the Chief of Staff can hand a piece of specialized analysis. The reminder names exactly two, financial-analyst and recruiter, and one location for financial data, the `financial_data/` directory.